`inference.gateway.streaming`, when `true`, changes the address that a self-hosted Claude Managed Agents server calls for two model gateway request formats. With `bedrock-invoke`, the server appends `-with-response-stream` to the value of `inference.gateway.url`. With `vertex-raw-predict`, it calls the same URL with `:streamRawPredict` substituted for `:rawPredict`. Keep `:rawPredict` in the configured URL even with streaming on. Both settings apply only with `inference.provider: gateway`.

```yaml
inference:
  gateway:
    format: vertex-raw-predict
    url: "https://gateway.example.com/{model}:rawPredict"  # stand-in hostname
    streaming: true
```